**Experiment proposal: move the compaction point later for a Claude Fable 5.1 agent**

**Motivation.** Our Claude API agent compacts on the client, meaning our code condenses the conversation, and it does so early to lower cost. On Claude Fable 5.1, a cache read is priced at 2.5 percent of input, or $0.25 USD per million tokens. Rereading 120,000 cached tokens therefore costs $0.03. That price belongs to this model and should not be assumed for others. Early compaction may be costing intelligence for a small saving.

**Arms.** Run the same tasks with the current trigger and with two later ones, then compare cost and task results.

**Compaction method.** Every arm swaps the full history for one summary message plus the new user turn, with nothing else kept. This design avoids failures of the prefix check, the API's test that a replayed thinking block has an unchanged system prompt, tool list, and message history ahead of it. No thinking block crosses the compaction boundary, so none can fail, and Claude Fable 5.1 begins its thinking again from the compacted conversation.

**Guarding against confounds.** Longer histories give the harness more turns to edit by accident. Before measuring, run a trial session with `thinking.block_binding.prefix_mismatch_behavior` set to `"drop_block"` and log `input_transformations` to find such edits. The setting requires the beta header `thinking-binding-controls-2026-08-01`.

**Measured runs.** A failed prefix check does not always produce a 400 error. With the same header, switch the setting to `"error"` so the API rejects an affected request with a 400 instead of dropping the invalid blocks, as `"drop_block"` does.